# Decision Guide: Scope, Open Questions and Handoffs in policy-starter

This guide covers situations that arise when drafting an AI usage policy with the `policy-starter` skill in Anthropic's ai-governance-legal plugin, and what the skill prescribes for each.

**If the user wants to skip choosing sections:** Claude is told to push back, saying "A policy that tries to cover everything covers nothing," and to offer the checklist of policy sections again. The skill accepts one or two rounds of negotiation and treats drafting with no scope as the failure mode.

**If a section the user left out seems necessary:** it stays out. Training is the skill's own example, and the belief that "a real policy needs training" does not justify adding it.

**If the organization has no position yet on an issue:** that issue belongs among the open questions. Two or three of these close each policy section, and the attorney must decide them before that part is ready.

**If only a detail is missing:** that is a job for an inline `[review]` flag, which the skill describes as the "fill in the specifics" kind of item, distinct from an open question.

**If more work is needed beyond the draft,** the choice of skill depends on the goal and on whether the policy has been adopted:

| Goal | Timing | Skill |
|---|---|---|
| Test the draft against a specific regulation or guidance | Before adoption | `/ai-governance-legal:reg-gap-analysis` |
| Produce per-use-case training notes | Once adopted | `/ai-governance-legal:aia-generation` |
| Check conformance of vendors the policy references | Once adopted | `/ai-governance-legal:vendor-ai-review` |